Adaptive thinking is the recommended replacement for extended thinking, the deprecated Claude API mode that uses `budget_tokens`. Migration takes three steps: delete `budget_tokens`, change the `thinking` type from `"enabled"` to `"adaptive"`, and pick an effort level, which controls depth and cost. The target model must accept adaptive thinking. In a Python SDK request, the `thinking` argument changes as follows, with effort chosen in addition:

```python
# Before
thinking={"type": "enabled", "budget_tokens": 10000}
# After
thinking={"type": "adaptive"}
```